**I just added the ORTEX plugin to Claude and honestly have no idea where to begin. Is there anything built in that walks a newcomer through it?**

There is. The ORTEX plugin for Claude includes a skill named `get-started`, whose job is to introduce the plugin. Its description sets out when it should be used: when the user has just added ORTEX, asks what ORTEX can do here, asks what data is available, or asks how to start using it. Your situation fits the first and last of those cases, so a question to Claude about what ORTEX data is available or how to begin is the kind of request that the skill is meant for.